# Questions and Answers on Step 1 of the procedure-coding Skill

**What is procedure-coding?**
It is a skill in Anthropic's `anthropics/healthcare` repository, at `plugins/healthcare/skills/procedure-coding`, that turns one encounter's documentation into CPT and HCPCS Level II procedure codes as a professional coder would build the claim. A user might invoke it with "what CPT codes apply" or "code this op note".

**What happens in Step 1?**
Claude is told to list every distinct billable service performed at the encounter across six categories: evaluation and management, ancillary services alongside the visit, procedures and surgery, laboratory and pathology, imaging, and medicine services.

**Is a blood draw part of the lab test?**
No. The skill treats a draw for any lab as a separately billable venipuncture, and each ordered test with a result in the note bills its own code. An ECG or pulse-ox performed in the visit is likewise coded on its own.

**How are injections and infusions during the visit handled?**
An injection, infusion or IV push codes the administration, and an add-on is coded for each additional sequential push or hour.

**Are lab panels split into components?**
They are not. CBC, BMP and CMP each bill as the panel code.

**What detail does imaging need?**
Each study is abstracted by modality and body part, together with the view/contrast detail that the note documents.

**Which services count as medicine services?**
The skill lists vaccinations administered, infusions, therapeutic injections, ECGs, pulmonary function and physical therapy.